Code that treats the first content block as the answer can break after a migration to Claude Haiku 5.5. Adaptive thinking is on by default for this model, so a Messages API response may begin with `thinking` blocks although the request had no `thinking` setting. Those blocks also have to travel back to the API unchanged alongside tool results. To find the answer regardless of order, select content blocks by their `type` field.